Four of a construction company's seven directors showed up, and the new general counsel does not yet know how many are required for the board to act. She wants the number and a record of where it came from.

That number is the quorum requirement, and the board-minutes skill in Anthropic's corporate-legal plugin gives Claude an order for establishing it. Claude first checks the company's charter and bylaws. If the charter is silent, Claude is told to research the applicable state corporate law for the default rule for that entity type.

The skill also requires a trail: whatever was confirmed goes into the drafting notes with its source and pinpoint, the exact place within that source. The plugin's outputs are drafts for attorney review, in which a lawyer reviews, verifies and decides.